**Installing a status line program on a macOS or Linux test device**

A status line program prints the organization text that Claude Desktop on third-party (3P) shows above the message box. To try a sample on a macOS or Linux test device, save it as `status-line` and copy it into a root-owned folder:

```bash
sudo mkdir -p /opt/example/bin
sudo cp status-line /opt/example/bin/status-line
sudo chown -R 0:0 /opt/example
sudo chmod 755 /opt/example /opt/example/bin /opt/example/bin/status-line
```

`chown` gives root the whole `/opt/example` tree, and mode `755` leaves group and others without write access. Claude Desktop requires both conditions for the file and every parent folder.